Mikhail Parakhin, Chief Technology Officer of Shopify, argued on the claude.com series Office Hours with Boris Cherny that the real payoff of working with Claude is doing what wasn't possible before. As his example, he said he had come up with a solution to a problem he had been trying to solve for seven years. He remarked: “I cannot solve it without the model, but the model cannot solve it without me either.”